**Python call for a workspace-level Claude Tag change**

*Q: What ID does a workspace update take, and what does the call look like?*

It takes the workspace's `slws_` ID, which List Slack Workspaces returns. The Claude Tag API is in beta, is available to Claude Enterprise organizations only, and needs an Enterprise Admin API key. This Python SDK request sets the guest policy, which governs what Claude does while a Slack guest is present, to `restrict`, so Claude doesn't answer while a guest is in a channel:

```python
import anthropic

client = anthropic.Anthropic()

workspace = client.beta.organization.claude_tag.slack_workspaces.update(
    "slws_011CZkZnWa7xPc3uJfZe5LgT",
    settings={"guest_policy": {"type": "restrict"}},
)

print(workspace.settings.guest_policy)
```

The value applies in every channel that doesn't set its own. Be aware that changing the guest policy can end Claude's running sessions in the channels that inherit it.